Two business partners disagree about how to tell Claude what their accounting practice looks like. Lena would paste the firm's web address, while Omar would just say what the colors are. The brand-style skill in Anthropic's Small Business plugin, which sets the look of the plugin's pages and documents, accepts both. With a pasted website link, the skill has Claude fetch the site using WebFetch and pull the logo URL, the tagline and the primary brand colors, which it takes from the CSS, the theme or the social-preview image. Lena does nothing but paste. With a plain-words description such as "navy and warm gray," "Forest green and cream" or "like a modern law firm," Claude is told to translate the words into real colors itself. Both paths are designed to cost the owner almost nothing.